Fetching web content during a Claude Messages API request comes with several optional controls: domain lists (`allowed_domains`, `blocked_domains`), citation settings (`citations`), a token limit for page text (`max_content_tokens`), `max_uses`, and a filter on where fetchable URLs come from (`url_sources`). An entry may add `allowed_callers`, `cache_control`, `defer_loading` and `strict` too. All of these belong to the `tools` entry named `web_fetch` whose type is `web_fetch_20250910`.

```json
{
  "type": "web_fetch_20250910",
  "name": "web_fetch",
  "max_uses": 5,
  "max_content_tokens": 20000
}
```